**The price of richer Text to SQL prompts**

Layering techniques onto a natural-language-to-SQL prompt carried a measurable price in one recorded test. Moving Claude 3.5 Sonnet from a basic prompt to one combining RAG (retrieved schema), few-shot examples and chain-of-thought reasoning took average latency from 1887 to 4614, average tokens from 309 to 984, and cost from 0.020 to 0.050. Claude 3 Haiku showed the same step-by-step rise, with latency going from 1561 to 2564. Both are older models, and the evaluation needs re-running for current ones. The data comes from the Promptfoo run in the Claude Cookbook guide "Text to SQL with Claude" (September 23, 2024).